# How to make Claude Code report costs at your contracted rates

Claude Code prices the tokens a developer uses at list price unless told otherwise. If your organization has negotiated rates, the dollar amounts in `/usage`, in the status line, and in OpenTelemetry metrics will disagree with your invoice. The `modelPricing` managed setting corrects the reported numbers. It needs Claude Code v2.1.242 or later, and it affects reporting only: what Anthropic charges stays the same.

**Step 1: Translate your contract into the setting.** `modelPricing` has two fields, and you can fill in either one or both.

- `overrides` holds the per-million-token rates for each model.
- `multiplier` is a single factor. A value below 1 expresses a flat discount, and a value above 1 expresses a markup. Markups work only on Claude Code v2.1.271 or later.

**Step 2: Deliver it as a managed setting.** Managed settings are the configuration an administrator pushes to developers. Any of four channels can carry `modelPricing`:

- server-managed settings
- an MDM policy
- `managed-settings.json`
- a policy helper

**Step 3: Check that it arrived.** Open a Claude Code session that has received the managed settings and type:

```text
/usage
```

Find the Session block. When the setting has loaded, its `Estimated cost` line shows the words `at your organization's configured rates`.

**Step 4: Keep it current.** The values you entered describe the contract you have today. Whenever the contract changes, edit `modelPricing` to match the new terms.